Before saving storage on a Bedrock project for Enterprise Frontier Safeguards (EFS), a platform gathers two ARNs and one account ID: the key's ARN, the bucket's ARN (for example `arn:aws:s3:::amzn-s3-demo-bucket`), and the ID of whichever AWS account owns that bucket. When the end customer holds the bucket in their own account, that account's ID is the one to collect. The values map, in that order, to `kmsKeyArn`, `s3BucketArn` and `s3BucketOwner` in an argument of the Amazon Bedrock command `aws bedrock put-project-data-retention-storage`:

```bash
--storage-configuration "kmsKeyArn=arn:aws:kms:us-east-1:111122223333:key/1234abcd-12ab-34cd-56ef-1234567890ab,s3BucketArn=arn:aws:s3:::amzn-s3-demo-bucket,s3BucketOwner=111122223333"
```